**Q: I've built plenty of tool loops, but this one's new to me. My Managed Agents custom tool call came back with an ask decision. What does my client send, and in what order?**

Send the confirmation first and the result second. For a custom tool defined under `tools.custom` in the Anthropic Terraform provider's `anthropic_beta_agent` resource, the server's decision appears in `evaluated_permission` on the call's `agent.custom_tool_use` event. When it is ask, the client proceeds like this:

1. It answers with `user.tool_confirmation`, naming the event id.
2. If it allowed the call, it runs the tool.
3. It then sends `user.custom_tool_result` for the same id.

Steps 2 and 3 apply only when the client allowed the call in its confirmation. Both messages refer to one id, that of the event for the call.